**What a user sees after asking to list TRES rollup rules**

A request such as "show my rollup rules" is answered with a numbered markdown table. For every rule, the table gives its name, ID, status and interval, followed by either a date range or the word "indefinite". It also summarizes the filters that define what the rule claims: wallet, asset, direction, fees, plus any optional filter. This layout is an instruction to Claude in tres-rollup-rules, the TRES Finance plugin skill for Claude Code that manages rules for aggregating sub-transactions.